Is an event about the entire reply, or about one block inside it? That question sorts the events of a Claude API stream, and the name of each type gives the answer. Events about a single block of text or tool use are called `content_block_start`, `content_block_delta` and `content_block_stop`. Events about the message overall are called `message_start`, `message_delta` and `message_stop`. Each level has a start, a delta (an update) and a stop, which makes six types.